**Is the outcomes feature in Claude Managed Agents Opus-only? I'd like the exact model IDs.**

It spans five model families. Outcomes, the beta Claude Managed Agents feature that iterates against a rubric, support these models:

- **Fable:** `claude-fable-5-2`, `claude-fable-5-1`, `claude-fable-5`
- **Mythos:** `claude-mythos-5-2`, `claude-mythos-5-1`, `claude-mythos-5`, `claude-mythos-preview`
- **Opus:** `claude-opus-5-6`, `claude-opus-5-5`, `claude-opus-5`, `claude-opus-4-8`, `claude-opus-4-7`, `claude-opus-4-6`, `claude-opus-4-5-20251101`
- **Sonnet:** `claude-sonnet-5-6`, `claude-sonnet-5-5`, `claude-sonnet-5`, `claude-sonnet-4-6`
- **Haiku:** `claude-haiku-5-5`, `claude-haiku-4-5-20251001`

That makes 20 models in total, seven of them Opus. Two IDs carry a date suffix that is part of the identifier: `claude-opus-4-5-20251101` and `claude-haiku-4-5-20251001`.